**Q: We've deployed managed allow and deny lists for MCP servers. Our people also add servers inside the Claude desktop app, though. Can we control where the app enforces those lists?**

Use `desktopMcpServersListScope`. This string setting chooses where the Claude desktop app checks the MCP servers that users add to it against your managed `allowedMcpServers` and `deniedMcpServers` lists. It works only in managed settings, so user, project and local files can't set it, and it requires Claude Desktop v6.28899.2 or later. The accepted values are `"code"`, `"all"` and `"off"`. Leaving it unset counts as `"code"`, which applies both lists in local Code tab sessions.